A security engineer granted a deploy tool's service account access to an internal endpoint, and the calls still come back 403. The deploy-rollout triage reference in Anthropic's On-Call Kit names the likely trap. A principal is the identity a request is authenticated as, and the reference says to ask "what principal actually arrives?", never "what did I configure?" In its fictional incident the deploy system authenticated through a forwarding proxy, so the receiver saw the proxy's service identity instead of the deploy system's. The grant listed the originator, and the principal that really arrived had never been granted, so every call was rejected with a 403. The reference puts it this way: "Identity through proxy chains is what the receiver's log says it is." The engineer should read the receiver's log and find which identity it records.